A public radio station's IT helper bot answers typed commands, and staff want a new one: "What was the last thing anyone did in our Claude account?" The developer needs a single event and nothing more.

The Compliance API's Activity Feed supplies it. Any key carrying the `read:compliance_activities` scope can call `GET /v1/compliance/activities`, and `?limit=1` trims the answer to the organization's most recent event:

```bash
curl --fail-with-body -sS \
  "https://api.anthropic.com/v1/compliance/activities?limit=1" \
  -H "x-api-key: $ANTHROPIC_COMPLIANCE_ACCESS_KEY" \
  -H "anthropic-version: 2026-10-21"
```

The reply is a JSON object rather than a bare list. Its `data` field is an array of `Activity` records, here holding one entry, and beside it sit `has_more`, `first_id` and `last_id`. The bot reads the first element of `data` and prints that record's `type` and `created_at`. The feed is available to both Claude Enterprise and Claude Console customers.